`run_custom_tool` and `approve` share one parameter list: the tool's name, then the tool's input as a `serde_json::Value`. The developer writes both for a Rust loop that streams Claude Managed Agents (beta) session events over SSE (server-sent events) with the Anthropic Rust SDK. The first yields a custom tool's output, and the second yields the decision on a paused call.

```rust
let output: String = run_custom_tool(name, input); // name: &str, input: &serde_json::Value
let allowed: bool = approve(&call.name, &call.input);
```

Running `cargo add serde_json` brings the crate that defines the input type into the project.